Suppose an application that uses async tools with the Claude Messages API sends a late result, which is a further `tool_result` for a call that was first answered with a running result. If a text block, an image or any other content sits in front of that late result, the request is rejected. The message of the resulting error contains the words `` `tool_result` blocks must come before other content ``, which point to block order as the problem.